What goes in a request is not always a model ID chosen directly; on one platform it is the name of a deployment. That name defaults to the model's alias where one exists and to the Claude API model ID otherwise, so a default Claude Haiku 5.5 deployment is reached as `claude-haiku-5-5`. Microsoft Foundry is the platform that serves Claude this way.